An agent built on Claude may call the model several times and run tools between those calls before its task is done. The wait from start to completion covers all of those model calls and all of those tool runs, not just one request. The metric for that full wait is time to last token (TTLT), which a developer can select in the `/claude-api latency-optimize` workflow as the latency metric that matters most.